**`injectHosts` in `sandbox.credentials.files`**

On a Claude Code `mask` entry, `injectHosts` is an array of host strings that narrows where the sandbox proxy substitutes the real credential for its placeholder. Each host must be one that `sandbox.network.allowedDomains` also allows, and matching ignores ports. Set the field on every entry, because otherwise the real value can go to any allowed host.

```json
{ "path": "~/.config/gh/hosts.yml", "mode": "mask", "injectHosts": ["api.github.com"] }
```